**Troubleshooting: a 400 from Claude Fable 5.1 or Claude Fable 5.2**

Several distinct causes produce an HTTP 400 on these two models. Match the request against each entry.

**The organization uses zero data retention (ZDR).** Claude Fable 5.2 and Claude Fable 5.1 are both Covered Models and require 30-day data retention. ZDR organizations get `400 invalid_request_error`, as they also do on Claude Fable 5, so dropping back to that model changes nothing. For Claude Fable 5.1, ZDR works only when Anthropic has expressly authorized it.

**The request forces a tool call.** Setting `tool_choice` to `any` or `tool` returns a 400 on Claude Fable 5.1. This was one of its three breaking changes from Claude Fable 5, and Claude Fable 5.2 keeps the behavior. Remove the forced choice.

**The request declares `computer_20251124`.** Claude Fable 5.2 rejects this older computer use tool everywhere except Amazon Bedrock. Code that passed on Bedrock can therefore fail on the Claude API. The replacement is `computer_toolset_20260801`.

**Earlier turns were edited.** Starting with Claude Fable 5.1, changing previous turns invalidates thinking blocks (the reasoning content a model returns), a behavior called "preserved thinking". On Claude Fable 5.1 an edited history might or might not draw a 400. For Bedrock and Vertex there is a cutoff: accounts and projects that first used Claude there on or after August 31, 2026 get the 400, while older ones might or might not. A beta with opt-in controls for this behavior exists on the Claude API, Claude Platform on AWS, Bedrock and Vertex; Foundry support is unconfirmed. On Claude Fable 5.2 the check is enforced for all accounts.